Finishing a migration, a Linux administrator named Tobias asks Claude to delete the whole staging folder he is working in, `/mnt/data`. He had set `CLAUDE_CODE_DISABLE_MOUNTED_DRIVE_RM_PROMPT=1` before starting Claude Code, uses Manual mode, and has an allow rule for `rm`, yet Claude Code asks for approval.

The variable removes only the mounted drive prompt, which covers recursive `rm` commands on paths such as `/mnt/data` or `/Volumes/USB`. It doesn't change which locations count as critical paths, the targets whose removal Claude Code checks separately. Both `/mnt` itself and the working directory itself stay critical paths, so `rm -rf` on either one still gets a prompt in Manual mode with that allow rule.

Tobias reads the command, confirms that the folder really should go, and approves the prompt to let the `rm` run.